**Before I let an agent loose, I'd like to pick the model and cap how far it can run. What knobs does the Python Claude Agent SDK give me, and are any of them preset?**

These settings live on `ClaudeAgentOptions`. The model-related fields are `model`, `fallback_model`, `betas`, `thinking` and `effort`. The limit fields are `max_turns` (an `int`, the maximum number of agentic turns), `max_budget_usd` (a `float`) and `task_budget`. There is also `output_format`, which takes a dict.

None of these carries a preset value: each defaults to `None`, apart from `betas`, which defaults to an empty list. Set the ones you want explicitly:

```python
from claude_agent_sdk import ClaudeAgentOptions

options = ClaudeAgentOptions(max_turns=10, max_budget_usd=2.0)
```